Two features share one Java codebase at a real-estate agency. The first asks Claude for plain listing blurbs. The second, newer one uses a capability that is still pre-release. A developer copying imports from the first class into the second wonders whether one set of types can serve both.

Each client path in the Claude API Java SDK has its own package. `client.messages()`, the non-beta path, uses types from `com.anthropic.models.messages.*`. `client.beta().messages()`, the beta path, uses types from `com.anthropic.models.beta.messages.*`.

```java
// blurb class, calls client.messages()
import com.anthropic.models.messages.*;
```

```java
// newer class, calls client.beta().messages()
import com.anthropic.models.beta.messages.*;
```

So the blurb class works with `Message` and `StopReason`, and the newer class works with `BetaMessage` and `BetaStopReason`. The memory tool is an example of a non-beta feature, while the MCP connector and context editing are beta.